Hana runs a small Model Context Protocol (MCP) server for a research lab and wants to publish two analysis workflows from it. She can serve individual files by URI but has no handler for reading directories, and she worries that this disqualifies her server.

It doesn't, because directory reading is optional in the MCP Skills extension, which serves skills (directories containing `SKILL.md` and optional supporting files) to clients. The extension's `directoryRead` setting indicates support for `resources/directory/read` and defaults to `false`. An empty extension object in `server/discover` announces Skills support without directory reading (protocol revision `2026-07-28` or later):

```json
{
  "capabilities": {
    "resources": {},
    "extensions": {
      "io.modelcontextprotocol/skills": {}
    }
  }
}
```

If Hana later implements `resources/directory/read`, she changes the empty object to `{"directoryRead": true}`. With either form, her server must implement `skills/list` and `skills/get`.